Setting up state for a newly added bot and cleaning up after a removed one are two jobs that a Zoom chatbot ties to webhook events. The `build-zoom-team-chat-app` skill, from the Zoom plugin in Anthropic's knowledge-work-plugins repository, pairs each job with a Chatbot API event: removal of the bot sends `app_deauthorized`, and adding the bot to an account sends `bot_installed`.